**Will Anthropic run my agent for me?**

*I mean all of it, including wherever it executes.*

Yes, through Claude Managed Agents. On that build path, Anthropic hosts three things: the agent loop (the cycle that drives the agent), tool execution, and the runtime that the agent runs in. It offloads more of the implementation to Anthropic than either of the other ways to build with Claude.

For comparison, the Claude Agent SDK provides the loop and tool execution but leaves you operating the process, and the Messages API leaves the loop, tools and infrastructure to you. The three paths trade control against offloaded work, so picking Managed Agents puts you at the end where Anthropic takes on the most and the Messages API's level of control is what you give up.